**A conversation about a preflight check that proved nothing**

Two engineers were debugging a data analysis feature built on the Claude Messages API. Their app uses Linked billing, the Claude Platform OAuth feature through which a customer's own Claude organization pays for usage in the product.

**Priya:** The token count succeeded with `billing_policy` in the body, and then the real request came back with a 400. I assumed that the count had validated the billing setup.

**Tomas:** It can't do that. `/v1/messages/count_tokens` accepts `billing_policy` when the beta header is present, and then it ignores the field. A successful count tells you nothing about whether a customer can be billed.

**Priya:** Could the header be wrong?

**Tomas:** Linked billing is in beta, and the header that it requires is `user-profiles-billing-2026-10-01`. You sent that value on both calls. What does the failing request do?

**Priya:** It runs an analysis with billable code execution features, and it's marked for the customer to pay.

**Tomas:** That pairing is the cause. When a request bills a linked customer and also uses billable code execution features, the API refuses it with a 400.

**Priya:** So the analysis feature has to go?

**Tomas:** No, only the payer changes. We send those requests as ones that our organization pays for, and the other Messages API calls can keep billing the customer. The exception is an organization that Anthropic has limited to billing customers. It can't pay for model requests itself, so that option isn't open to it. We aren't under that limit.